Disabling thinking is one habit that may not survive an upgrade from Claude Sonnet 5.5. Altering earlier messages, the tools, or the system prompt of an existing conversation is another. Anthropic named both on December 21, 2026, as examples of Claude Sonnet 5.5 code that can break once it targets `claude-sonnet-5-6`. A team whose integration was written for the older model should hold off on switching until it has gone through the Claude Sonnet 5.6 migration checklist.